The charge group of the Binder Gauntlet developability descriptors covers isoelectric point (pI), net charge at pH 7.4, and the fraction of charged residues (D, E, K, R). It also includes the largest positive (K, R) and negative (D, E) surface regions, the extreme net charge over any 10-residue window, and the longest charged run. A surface region here is a sum of accessible surface over exposed same-class residues within 10 Å. The group is defined in the back-tests page, `binder-gauntlet/backtests.md`.